**Q: Am I right that in the On-Call Kit's investigation notes, a bare "70% sure" isn't enough, and you have to say what the other 30% is?**

Yes. In an investigation entry in `lessons.md`, the incident log of Anthropic's On-Call Kit (anthropics/oncall-kit), the "Confidence" field gives an approximate percentage (~N%) and names what the remaining percentage is. The template's webhook example puts ~70% on the sender's identity being rewritten in transit and names the remaining 30% as a silent drop between the proxy hops.

The neighboring field, "Rabbit holes eliminated," pairs each hypothesis with the evidence that killed it. In the same example, "receiver was down" is ruled out by an uptime graph that stayed flat-green all week, and "config reverted" by a template history showing no change.